A newsroom tool uses a multiagent Claude Managed Agents session, in which the session's agent delegates fact-gathering to other agents. A developer watching from her terminal sees the lead agent hand out work and get replies, but she wants to follow each delegate's own thread as well.

The two views of the ant CLI's `ant beta:sessions connect` command (version 1.32.0 or later) differ on this point. The terminal view follows the session's primary thread, which includes the messages exchanged between the agent that the session runs and the agents it delegates to. The browser viewer follows every thread of a multiagent session. To get it, she adds `--web`, which opens the Claude Console's session viewer:

```bash
ant beta:sessions connect sesn_011CZkZAtmR3yMPDzynEDxu7 --web
```

The terminal view remains enough when the handoffs and replies are all she needs.